**Applying a reviewed change from the command line**

Noor works on the platform team of a food delivery company. Her team has approved a change to its Claude Desktop settings, and she wants to apply it without clicking through the Enterprise Admin Console. She has `desktop-config.json`, saved from an Admin API read.

She replaces the configuration in two steps with a key that has the `write:desktop_config` scope, stored in `ANTHROPIC_ADMIN_KEY`:

```bash
jq -e 'select(.version != null) | {config, status, group_settings, expected_version: .version}' \
  desktop-config.json > update.json
# Edit update.json, then:
curl -sS --fail-with-body -X POST https://api.anthropic.com/v1/organizations/desktop_config \
  -H "x-api-key: $ANTHROPIC_ADMIN_KEY" \
  -H "anthropic-version: 2023-06-01" \
  -H "content-type: application/json" \
  -d @update.json
```

The `jq` command drops `version`, `checksum`, and `updated_at`, which a write rejects with `400`, and copies the version that she read into `expected_version`. The POST replaces the whole document and fails with `409` if someone changed it in the meantime. `--fail-with-body` needs curl 7.76 or later.